"Check this device's alert history in Resolve, then post a summary to our incident channel in Slack." This single request to Claude spans two products, a remote monitoring and management platform and Slack. It is the example that the Claude marketplace listing for the LogMeIn Resolve connector gives for connecting Resolve with a user's other tools.